**Starting a blank threaded conversation in C#**

Python and TypeScript code can create a message thread helper without supplying any messages, but C# code cannot skip that property. In the C# `Anthropic` SDK, 13.2.0 or later, a conversation on a message thread (the beta feature that keeps Claude's history server-side) begins with an explicitly empty list when nothing has been said yet:

```csharp
client.Beta.Messages.Thread(new ThreadCreateParams { ..., Messages = [] })
```

`Messages` is required on `ThreadCreateParams`. If the `Thread` method seems to be missing from the client, note that it is an extension method, found in `Anthropic.Helpers.Beta`.